The `-agent` flag of `cma-server check-gateway` takes the ID of an agent that the MCP gateway allows. The command belongs to self-hosted Claude Managed Agents, and it tests a gateway by sending valid and invalid agent identity tokens, the signed JWTs that name an agent.

```bash
./cma-server check-gateway -config check-gateway.yaml -agent agent_011CYm1BLqPXpQRk5khsSXrs \
  -url https://mcp-gateway.example.com/tickets
```

Here `check-gateway.yaml` is a settings file of the command's own. Run the command with `sudo` if root owns the signing key.